**Q: Scheduled job for Claude Enterprise limit increase requests: does the list call give enough to decide on?**

Yes. Begin each run by listing pending requests through the Spend Limits API, shown here in the Python SDK:

```python
client = anthropic.Anthropic()

increase_requests = client.beta.organization.spend_limits.increase_requests.list(
    status=["pending"], limit=100
)

for increase_request in increase_requests:
    print(f"{increase_request.id}: {increase_request.status}")
```

Each pending request identifies the requester by `actor.user_id` and carries a live `spend_summary` with their current effective `amount` (the cap) and `period_to_date_spend`. That is enough to apply your policy without a separate lookup. The job then approves or denies each request. Listing requires `read:spend_limits` on an Enterprise Admin API key, resolving requires `write:spend_limits`, and results are paginated, so read every page.